**Do failed fetches use up `max_uses`?**

*I set `max_uses` to 3 on web fetch. Two fetches errored out. Those shouldn't count, right? Also, what's the limit if I drop the parameter?*

They do count. In the Messages API, the web fetch tool's `max_uses` parameter limits the number of fetches in a single turn, and failed fetches are included, so your two errors left room for one more. If you omit the parameter, there is no default limit.

One exception matters for Resumable Messages, which are in beta. When you resume a turn with a resumption token, `max_uses` applies to each request and not to the whole turn, so that turn can make more than `max_uses` calls in total.